# Troubleshooting entry: route mistakes to catch before starting an MCP tunnel

**Applies to:** a Claude Enterprise MCP tunnel deployed on a Linux host with Docker Compose. A route pairs a name with the internal address of a server that the tunnel reaches. The tunnel stack cannot do without one, so define at least a single route.

**The name has capitals or underscores.** A name such as `Wiki_Search` breaks the rule. Only lowercase letters, digits, and hyphens are allowed, so write `wiki-search`.

**The URL ends in a path or has no port.** The required form is `scheme://host:port` with nothing after the port. Change `http://10.0.12.7:9000/mcp` to `http://10.0.12.7:9000`.

**The URL is `https://` and no CA is configured.** Such a route also needs one of two proxy settings: `include_system_cas`, or a `ca_file` that you mount.

**The route is in only one file.** Every route appears in two places, the proxy config with its URL and the tunnel client config by name:

```yaml
# config/mcp-proxy.yaml
routes:
  search: http://10.0.12.7:9000
```

```yaml
# config/tunnel-client.yaml
servers:
  - name: search
```

**A second install has a different list.** When you add another install of an existing tunnel, give it the same routes.

**The target doesn't require OAuth.** Remove the route. The only acceptable targets are MCP servers that require OAuth and, when sign-in needs it, their authorization server.

**The authorization server has no route.** OAuth sign-in through the tunnel needs a route to that server in two cases: it sits inside your network, or its source-IP allowlist blocks Anthropic.